Batch processing is the Claude API cost lever most notable for adding latency, and re-running failures at higher effort adds latency too. They are among several levers that reduce spend while lengthening the time to a result. For a project in which both cost and speed matter, a cost report should give seconds beside dollars so that the added delay is visible next to the saving.